# Compatibility Reference: Web Fetch Platforms, Versions and Models

Claude's web fetch tool reads webpages and PDFs from specified URLs. Whether a deployment can use a given capability depends on its version, platform and model.

**Versions**

| Tool version | Capabilities |
|---|---|
| `web_fetch_20250910` | Basic fetch |
| `web_fetch_20260209` | Dynamic filtering only |
| `web_fetch_20260309` | Dynamic filtering, cache bypass |
| `web_fetch_20260318` (latest) | Dynamic filtering, plus response inclusion control for agentic workflows |

Dynamic filtering means that Claude runs code it has written to trim fetched content before that content enters the context window.

**Platforms**

Four platforms provide web fetch, with and without dynamic filtering: the Claude API, Claude Platform on AWS, Claude Models on Google Cloud (Anthropic managed) and Microsoft Foundry. Foundry divides by hosting. An Anthropic-hosted deployment accepts every version in the table. An Azure-hosted deployment accepts `web_fetch_20250910` alone, which rules out dynamic filtering, response inclusion and cache bypass.

**Models**

- Fable: `claude-fable-5-2`, `claude-fable-5-1`, `claude-fable-5`
- Mythos: `claude-mythos-5-2`, `claude-mythos-5-1`, `claude-mythos-5`, `claude-mythos-preview`
- Opus: `claude-opus-5-6`, `claude-opus-5-5`, `claude-opus-5`, `claude-opus-4-8`, `claude-opus-4-7`, `claude-opus-4-6`, `claude-opus-4-5-20251101`
- Sonnet: `claude-sonnet-5-6`, `claude-sonnet-5-5`, `claude-sonnet-5`, `claude-sonnet-4-6`
- Haiku: `claude-haiku-5-5`, `claude-haiku-4-5-20251001`

Claude Mythos Preview has its own, shorter platform list: web fetch for `claude-mythos-preview` is offered on the Claude API and on Microsoft Foundry.

**Reading the lists together**

A team on an Azure-hosted Foundry deployment writes its tool entry as `{"type": "web_fetch_20250910", "name": "web_fetch"}` whichever supported model it selects. The same team would need another platform, or an Anthropic-hosted Foundry deployment, to use cache bypass.